**Q: Can I sort my transcript by the timestamp on each assistant message? I'm using the TypeScript Agent SDK and it looks like the obvious key.**

Don't order messages by it. The `timestamp` field on `SDKAssistantMessage` is the ISO 8601 time when the content finished generating on the process that produced it, and it comes from that machine's clock. Use it for display only.

One API turn can produce several assistant messages that share a `message.id`, and each has its own `timestamp`. The field is also optional, so fall back to the time you received the message when it's absent:

```typescript
function displayTime(msg: SDKAssistantMessage, receivedAt: Date) {
  return msg.timestamp ?? receivedAt.toISOString();
}
```